**Q: In `find_one_by` on `anthropic_beta_deployment`, I was planning to set `status = "active"` together with `include_archived = true`. That should work, right?**

A: No. In the Anthropic Terraform provider's `anthropic_beta_deployment` data source, the `status` and `include_archived` filters cannot be combined. `status` accepts `active` or `paused`, and omitting it covers both. `include_archived` defaults to false, which excludes archived Claude Managed Agents deployments from the lookup. To bring archived deployments in, set `include_archived` to true instead of filtering by status, and leave `status` out:

```hcl
data "anthropic_beta_deployment" "example" {
  find_one_by = {
    agent_id         = var.agent_id
    include_archived = true
  }
}
```